Company Overview and Company History are the first two sections of the research document produced in Task 1 of Anthropic's initiating-coverage skill, from the financial-services repository. The Overview explains in plain English what the company does, then how it makes money, where it operates, and how large it is in revenue, employees and customers. The History covers the founding story, a timeline of major milestones, strategic pivots or transformations, key acquisitions, and developments from the last 1-2 years.